In the Anthropic Terraform provider's `anthropic_beta_bedrock_memory` resource, `precondition` (the condition a memory must meet for an update to apply) nests two levels that share a name. The first level is a required attribute, `precondition.content_sha256`. Inside it is an optional string, also called `content_sha256`, holding the expected hash of the stored memory as 64 lowercase hexadecimal characters. The value is typically the `content_sha256` returned by a prior read or list call.